A hobbyist built a chord-chart editor as a static web page with no server, and wants musicians to log in with their Claude accounts. In the Claude Console she sees browsers listed under **Public client** and plans to call the token endpoint straight from the page's JavaScript.

That plan doesn't fit signing in with Claude (beta). The token endpoint doesn't support CORS, the mechanism that lets a web page call a server on another origin. An app that runs only in a browser should therefore add a back end, a server that she runs, and choose a confidential client, despite the Console's listing. The back end then authenticates the app, using either a client secret created in the Console or a signed JWT called a client assertion.